**Q: Sample catch order for the Anthropic Java and C# SDKs? I know the Python version ends on a status class, but not what these two use.**

Both chains start with the 404 class, continue with the 429 class and close with the SDK's base class. For Claude API calls in Java, with classes from `com.anthropic.errors.*`:

```java
catch (NotFoundException) ... catch (RateLimitException) ... catch (AnthropicServiceException)
```

The C# equivalent prefixes each name with `Anthropic`:

```csharp
catch (AnthropicNotFoundException) ... catch (AnthropicRateLimitException) ... catch (AnthropicApiException)
```

The base classes differ, so don't carry one name across languages: Java ends on `AnthropicServiceException` and C# ends on `AnthropicApiException`. Keeping the specific classes ahead of the base class lets a bad model ID (404) and a rate limit (429) each get their own handling.